# The Scientific Problem Selection Skill: What It Is and What It Covers

The Scientific Problem Selection skill is a systematic workflow that can be added to Claude. It is based on Fischbach et al., 2024, and it guides scientists from initial ideation through project execution. Its purpose is to help a researcher choose a high-impact problem.

## The activities in the workflow

Five activities make up the workflow:

1. **Idea generation.** New ideas are produced through structured "intuition pumps," the workflow's name for its devices for generating ideas.
2. **Risk assessment.** Risk is assessed rigorously through assumption analysis.
3. **Metric selection.** The scientist selects success metrics that are appropriate for the project.
4. **Parameter fixing.** Parameters of the project are fixed strategically.
5. **Handling adversity.** Decision trees are used to navigate the adversity that projects inevitably encounter.

Taken together, these activities reach from the first idea to the difficulties that arise once the work is underway.

## Intended users

Scientists and engineers are the audience, at any career stage and in any domain of research. A graduate student choosing a first project and a senior engineer refining a long-running research direction both fall within it. What they share is a wish to deliberate carefully on the selection and refinement of a scientific problem.

## Scope of use

Running the entire workflow is optional. The Scientific Problem Selection skill can act as an end-to-end collaborator across the whole process, or it can be used for any single step. A researcher who already has a problem in hand might use it only for assumption analysis or only for selecting success metrics.